Shortly after a worker claims its work, a session in a self-hosted Claude Managed Agents environment goes quiet: it is `idle`, the stop reason is `requires_action`, and no error event was emitted. That pattern points to a memory store that failed to mount, which made the worker fail the work item. The worker log names the host problem, such as an unwritable `/mnt/memory`. Once the host is corrected, the work has to go back on the queue so that a new claim retries the mount, and sending `user.interrupt` does that.